**The same permission question every single morning**

Jonas, a project coordinator, approves the same connector tool each day at 8:00 AM and wonders why Claude never remembers yesterday's answer.

Each run of a scheduled task (a prompt saved with a schedule) in Claude Desktop on third-party (3P) is a new session, so an approval for that run alone ends with it. For the task to finish unattended, he answers the connector tool prompt once with the option that lasts:

* Claude tab: **Allow for all scheduled runs**
* Code tab: **Always allow**
* Under an administrator's time limit: an option such as **Allow for 7 days**

If none of these appears, the administrator's `toolPolicy` may set that tool to `"ask"`. Such a tool has no lasting option, so every run in which Claude calls it waits for the user.